Returning text from a native library to C# means converting the native pointer into a managed `String^`, and the Zoom plugin's Windows Video SDK guide returns `nullptr` instead whenever that pointer is null. For a UTF-8 `char*`, the C++/CLI conversion passes the pointer, `0`, `strlen(name)` and `System::Text::Encoding::UTF8`; for a `wchar_t*` it passes the pointer alone. The expression that creates the string in each case is `gcnew String`.

```cpp
String^ GetNameUtf8() {
    const char* name = m_pNative->getNameUtf8();
    return name ? gcnew String(name, 0, strlen(name), System::Text::Encoding::UTF8) : nullptr;
}
```